# The numbers behind an MCP tunnel: lifetimes, key sizes and limits

Operators of MCP tunnels on Claude Platform, a research preview feature, meet a small set of figures repeatedly. The table groups them by what they govern.

| Item | Figure |
| --- | --- |
| CA generated by the setup component | ECDSA P-256, valid for 5 years |
| Server certificate generated by the setup component | RSA 4096-bit, wildcard SAN, valid for 90 days |
| Smallest RSA key for a CA or server certificate | 2048-bit |
| Smallest ECDSA curve for either certificate | P-256 |
| Weakest signature for either certificate | SHA-256 |
| Active CA certificates per tunnel | up to two |
| Proxy `shutdown_timeout` default | `30s` |

The first two rows describe what the setup component produces, and the next three describe minimums. The generated CA sits exactly at the ECDSA floor, and the generated server key is well above the RSA floor. Teams relying on the setup component need not make this comparison, since its certificates are compliant automatically. The minimums matter only to teams that issue certificates from their own PKI, and for them both the CA and the server certificate must also be inside their validity periods.

The limit of two active CAs is what makes zero-downtime rotation possible: a replacement CA, uploaded with `POST /v1/tunnels/{tunnel_id}/certificates`, can be active alongside the current one.

The last row belongs to the proxy, not to the certificates. `shutdown_timeout` is how long a graceful shutdown waits for requests still in flight. Its companion operational setting, `log_level`, starts at `info` and also accepts `debug`, `warn` and `error`.